Two colleagues at a museum's digital team keep their plans differently. Dana's work lives in a project tracker, while Omar has only a spreadsheet and a screenshot of a slide. Omar assumes he must re-enter everything before he can get help.

He does not have to. The roadmap-update skill in Anthropic's Product Management plugin begins by understanding the current state, and it handles both cases. When a project tracker is connected, as for Dana, it tells Claude to pull current roadmap items with their statuses, assignees and dates, to identify items that are overdue, at risk or recently completed, and to surface any items without clear owners or dates. When no project management tool is connected, it has Claude ask the user to describe, paste or upload the roadmap. Any format is accepted: list, table, spreadsheet, screenshot or prose description.